The `actor` object on a Claude Compliance API activity is a discriminated union, meaning one field, `type`, decides which other fields it holds. The Activity Feed documents seven values: `user_actor`, `api_actor`, `admin_api_key_actor`, `unauthenticated_user_actor`, `anthropic_actor`, `system_actor` and `scim_directory_sync_actor`. Read `actor.type` before touching anything else in the object. A handler stays forward compatible by passing through values of `actor.type` or the activity `type` that it does not recognize and by ignoring fields it does not expect.